A development director at a youth sports league saw two live times listed for a briefing on hosting a fellow, and a fundraising event threatened to clash with both. He wondered whether he had to attend each one and what he would lose by missing them. The live webinar "Claude Corps Cohort 2: How to Become a Host Organization", from Anthropic, CodePath and Social Finance, was offered in two sessions that covered the same content, so attending one was enough. Everyone who registered was to get the recording, which covered him if he could make neither. The program also included an open Q&A, where attendees were invited to bring questions about hosting, intake, matching and contracts. The webinar is listed as available on demand.